# Four limits of the browser use tool

The browser use tool gives Claude a set of member tools, such as `navigate`, `read_page`, `left_click` and `screenshot`, through one `browser_toolset_20260801` entry in a Messages API request. Your application carries out each call in a browser that it runs. Four limits shape how that application should be built.

**Streaming delivers inputs whole.** In a streamed response, the `input` of a member call comes as a single, complete `input_json_delta`. Your client does not see the arguments of a `navigate` or `left_click` call build up piece by piece.

**Element references are best-effort.** A reference such as `ref_3` identifies an element on the page, which lets Claude act through page structure. Highly dynamic pages might not expose stable references. Virtualized lists, interfaces rendered on a canvas and pages that re-render on scroll are the typical cases. On those pages a supported model, for example Claude Opus 5.5, falls back to screenshots and clicks at coordinates.

**Console and network reports are bounded by your automation.** The members `read_console` and `read_network` return console entries and network entries. They can report only what your browser automation is able to capture, and their record of a tab begins at the moment the automation attached to it.

**General agent limits are inherited.** The computer use tool, which controls a whole desktop through screenshots and coordinates, has known limits in latency, vision accuracy and exposure to prompt injection. All three carry over to browser use. Prompt injection is relevant because Claude reads live webpages, and everything a page supplies is untrusted input.